**Require repository access to view your shared sessions** is a toggle on Max, Ultra and Pro plans, and it is off by default. Turning it on limits the Claude Code cloud sessions a user shares to recipients who have access to each session's private repositories. It does not give the same protection to Remote Control sessions, since people without repository access may be able to open those links.